Claude Opus 4.8 has a tool use system prompt of 290 tokens when `tool_choice` is `auto` or `none`, and 410 tokens when it is `any` or `tool`. Claude Sonnet 5 has 354 tokens and 474 tokens for those same two cases. The Claude API includes this prompt automatically to enable tool use, and the counts assume at least one tool in the request.